A design lead at a bracket supplier has three candidate geometries and a manager who wants a written recommendation by Friday. She needs a structured way to compare them on cost, weight and ease of machining. The trade-study-report skill in Anthropic's Claude for Manufacturing plugin is built around a trade-study matrix with four parts. Criteria are what matters, such as cost, mass, manufacturability, lead time, stiffness, thermal performance and serviceability. Weights say how much each criterion matters and are usually percentages summing to 100. Options are the candidate designs, often the variants produced by the `design-space-explore` skill. Scores rate each option against each criterion. For her study, the three geometries are the options, her chosen concerns become the criteria, and every geometry needs a score under every one of them.